# Briefing for database administrators: what a self-hosted Claude Managed Agents upgrade asks of you

Each upgrade of self-hosted Claude Managed Agents runs a migration that changes the database schema before the servers start. On Kubernetes it is a Job, inspected with these commands, where `$server` holds the name of the server Deployment:

```bash
kubectl -n cma-server logs job/$server-migrate
kubectl -n cma-server get job $server-migrate
```

## When to look

Be present while `helm upgrade` waits. The log can vanish after the Job stops retrying, and recovering a failed upgrade's lost log takes another `helm upgrade`, read during its wait.

## Long index builds

A Helm timeout does not stop the Job. The migration tolerates repetition, but a new attempt sends any unfinished index build back to its start. If the log is free of problems, advise the team to wait for the Job, since a large database might simply be slow, and to upgrade again afterward.

## Blocking transactions

Two repeated lines point to another transaction in the way: `a migration still waits for {lock}` and `the database ended a migration's wait for {lock}`. Letting the blocker complete is the preferred course, because ending it throws away its uncommitted work. To end it anyway, run:

```sql
SELECT pg_terminate_backend(<pid>);
```

The `pid` comes from the log line. Where the line lacks one, use `pg_blocking_pids(pid)` on the waiting migration's row in `pg_stat_activity`. The team reruns `helm upgrade` once the Job has finished or failed.

## Refused migrations

After `servers of another release are still running`, the database is exactly as it was. The operators repeat the upgrade from the step named "Stop running work" and confirm that each server stops. Any server that shut down uncleanly is counted as running for 20 seconds, so they wait that long.